**`MARKER_COUNT`: checking frontmatter structure**

`MARKER_COUNT` is the variable that plugin-dev's plugin-settings parsing guide uses to validate the structure of a `.claude/plugin-name.local.md` file, the settings file of a Claude Code plugin. It holds the number of lines consisting only of `---`, counted with `grep -c`. When that number is below 2, the file is rejected as missing its frontmatter markers.

```bash
MARKER_COUNT=$(grep -c '^---$' "$FILE" 2>/dev/null || echo "0")

if [[ $MARKER_COUNT -lt 2 ]]; then
  echo "Invalid settings file: missing frontmatter markers" >&2
  exit 1
fi
```